Changing the lock doesn't remove a key that an intruder already cut, and a recycling hauler's IT lead wonders whether the same holds for the setup token she just had revoked. It had been readable in a shared ticket, and it belongs to the Claude Enterprise MCP tunnel for the pickup-scheduling assistant.

The worry is justified. Until the revoke, anyone holding the setup token could add a certificate authority (CA) to the tunnel, and a CA added that way stays active after the token is revoked.

Finding such an addition takes two people. The engineer who runs the tunnel stack lists the CAs that should be there, starting from the CA fingerprint of each install. The Owner takes that list to the tunnel's page, compares it with the entries under **Certificates**, and checks each token as well.